Priya maintains the backend for a bike-rental service and has three unrelated tickets due this week. She works on one, waits for it to finish, then starts the next, and wishes she could have a second Claude Code working on another ticket at the same time.

Parallel sessions in Claude Code fit this need. A parallel session is another full Claude Code instance that works a separate task in its own Git worktree, a separate checkout on its own branch. Every session keeps its own conversation and its own context window. Priya opens one terminal per ticket and starts a session in each, for example:

```
claude --worktree fix-rate-limit
```

With that arrangement, one engineer drives several streams of work at once, steering and reviewing each of them.